When a schema exchanged over the Model Context Protocol (MCP) carries no `$schema` field, the receiving client or server still has to know which rules apply to it. Revision 2026-07-28 of MCP settles this with one mandatory baseline: such schemas are handled as JSON Schema 2020-12, and supporting that dialect for them is a MUST for clients and servers alike. Publishing the list of schema dialects that an implementation accepts is a weaker obligation, stated as a SHOULD.